**Where do I add GitLab in Claude Tag?**

*New admin here. I've got a `glpat-` token from GitLab and no idea where it goes.*

As an admin, follow these steps:

1. Open **Organization settings > Claude Tag > Claude's connectors** (https://claude.ai/admin-settings/claude-tag?access=connectors).
2. Click **Add** and select **GitLab**.
3. Paste your token.
4. If you run self-managed GitLab, switch to the **Advanced** tab and enter your instance's hostname under **Allowed websites**.
5. Click **Connect** to save.

Think about reach before step 5. The first credential you add for a service from the **Claude's connectors** tab turns on in every workspace and channel the moment you save it, so decide on any narrower reach beforehand.